**Q: Where in the Anthropic Console do I actually draft a prompt and try it out against the API?**

That is the job of the Workbench, the Anthropic Console's interactive environment for testing API calls. Anthropic lists three things you can do there while writing a prompt: structure it effectively, incorporate examples, and integrate external tools. In its post on the upgraded Console, Anthropic presented the Workbench as the tool for writing prompts, alongside separate Console features that generate prompts automatically, evaluate model responses, and improve existing prompts.